**Stopping a Message Batch before it finishes**

Suppose a batch of Message creation requests has gone to the Claude API and turns out to contain the wrong prompts. As long as its processing has not ended, that Message Batch can still be canceled, at whatever point it has reached. The caller puts the batch's identifier in place of `{message_batch_id}` and sends this request:

```
POST /v1/messages/batches/{message_batch_id}/cancel
```

The Claude API calls this endpoint Cancel a Message Batch.